The Deployments API, the part of the Claude API that creates and manages scheduled deployments, belongs to Claude Managed Agents and requires the beta header `managed-agents-2026-04-01`. A scheduled deployment lets an agent start sessions autonomously on a cron schedule. The feature carries beta status for all models through the Managed Agents API. It is offered on the Claude API, on Claude Platform on AWS, and on Claude Models on Google Cloud (Anthropic managed), and it is in beta on each of them.